# Service accounts in the Claude API and what can change about them

A service account in the Claude API is a named non-human identity within the caller's organization. It is a pure identity, consisting of a name plus an organization. Authorization is held by whatever references the account, such as workload identity federation rules.

The beta Update Service Account endpoint edits an existing account:

```
POST /v1/organizations/service_accounts/{service_account_id}
```

The path parameter `service_account_id` is a string holding the ID of the account to update. Two properties are mutable through this call: `description` and `organization_role`. The `name` is not among them, so an account named `ci-deploy-bot` cannot be renamed by an update. An archived account is closed to edits altogether, and a request that targets one returns HTTP 400.

A successful call returns a `BetaServiceAccount` object. This example 200 response illustrates the shape:

```json
{
  "id": "svac_01SDCCSbTxrXDpWc1phhtcfK",
  "archived_at": "2019-12-27T18:11:19.117Z",
  "archived_by_actor_id": "archived_by_actor_id",
  "created_at": "2024-10-30T23:58:27.427722Z",
  "created_by_actor_id": "created_by_actor_id",
  "description": "description",
  "name": "ci-deploy-bot",
  "organization_role": "admin",
  "type": "service_account",
  "updated_at": "2024-10-30T23:58:27.427722Z",
  "updated_by_actor_id": "updated_by_actor_id"
}
```

The fields fall into three groups. Identity is described by `id`, `name` and `type`, whose value is `"service_account"`. The editable pair is `description` and `organization_role`. The remaining six fields pair a timestamp with an actor ID for each of three events: `created_at` with `created_by_actor_id`, `updated_at` with `updated_by_actor_id`, and `archived_at` with `archived_by_actor_id`.